A Word file can receive a comment without first being unpacked into a directory. In Anthropic's docx skill, published in the anthropics/skills repository, Claude points the comment helper at the `.docx` itself and names the file to write with the `-o` flag. Here the input is `contract.docx`, the output is `annotated.docx`, and the program doing the work is `scripts/comment.py`:

```bash
python scripts/comment.py contract.docx "This cap is too low" -o annotated.docx
```